**Team style guide: constructing Claude API clients in our Python code**

These rules apply wherever we use the Anthropic Python SDK (`anthropic`).

**Rule 1: Write the bare constructor by default.**

```python
import anthropic

client = anthropic.Anthropic()
```

This is the preferred form for local development. Do not paste a key into a file.

**Rule 2: Supply credentials from outside the code.** The bare constructor resolves them from the environment, and any one of these works: the `ANTHROPIC_API_KEY` variable, the `ANTHROPIC_AUTH_TOKEN` variable, or a profile made with `ant auth login`.

**Rule 3: Justify every use of `api_key`.** The form below is allowed only where a particular key must be injected. Add a comment that says why.

```python
client = anthropic.Anthropic(api_key="your-api-key")
```

**Rule 4: Name the workspace when the key does not.** Some API keys are not scoped to one workspace. With such a key, send the workspace ID (it begins `wrkspc_`) in the `anthropic-workspace-id` header, which is set through `default_headers`:

```python
client = anthropic.Anthropic(default_headers={"anthropic-workspace-id": "wrkspc_..."})
```

**Rule 5: Handle one-off limits at the call site.** If one request needs its own timeout or retry count, chain `with_options()` ahead of it. Other code that shares the client is unaffected, because the client's own settings stay as they were.

```python
client.with_options(timeout=5.0, max_retries=5).messages.create(
    model="claude-opus-5-6",
    max_tokens=1024,
    messages=[{"role": "user", "content": "Hello"}],
)
```